**Some of our staff signed up for Claude with their work email before we bought Claude Enterprise. Those accounts fall under our admin controls automatically now, don't they?**

They don't. Non-Enterprise accounts that employees created with a work email stay outside your organization until you claim your domain, and so does everything done in them. New sign-ups have the same gap: until claiming is on, people on your domain can sign up outside the organization, where none of your controls reach them.

Domain claiming, which routes everyone signing in with that domain's address into your organization, closes the gap. It cannot be reversed and the original personal accounts are deactivated, so forewarn those members before you initiate it.